**Detaching a workspace from a Claude API service account**

Ending the link between a service account and one of its workspaces means naming both in the URL, the account first and the workspace last. The request is a **DELETE** to `/v1/organizations/service_accounts/{service_account_id}/workspaces/{workspace_id}`. It cannot be authorized with an Admin API key; the caller supplies an OAuth access token that carries the `org:admin` scope. This operation is titled Remove Workspace From Service Account in the beta organization reference of the Claude API.